**One GitHub owner publishes a dozen plugin marketplaces and I'd rather not list each repo in our Claude Code blocklist. Is there a shorter way?**

Yes, use the owner-wildcard form `"owner/*"` in a `github` entry of the managed-only `blockedMarketplaces` setting. It blocks every marketplace repository under that GitHub owner. For an owner named `untrusted`:

```json
{
  "blockedMarketplaces": [
    { "source": "github", "repo": "untrusted/*" }
  ]
}
```

The wildcard form requires Claude Code v2.1.223 or later, so check the versions on your machines before depending on it. As with any entry in this list, Claude Code checks it on marketplace add and on plugin install, update, refresh and auto-update.